`/goal` in Claude Code keeps Claude working until a stated condition holds, and it is meant for substantial work with a verifiable end state. Typical uses pair a task with its finish line:

* Migrate a module to a new API until every call site compiles and tests pass.
* Implement a design doc until all acceptance criteria hold.
* Split a large file into focused modules until each is under a size budget.
* Work through a labeled issue backlog until the queue is empty.